**1,024 hooks and 16,384 characters: what these Claude Code numbers cap**

Within one session of Claude Code v2.1.304 or later, 1,024 is the most hooks that skills from one source may register, and 16,384 is the most characters their matchers may add up to. Matchers count once for each hook beneath them, so a 100-character matcher over three hooks uses 300 characters. The allowances aren't shared across sources, because the project, the personal skills folder and each plugin have their own. Together these caps form the per-source hook limit on skill frontmatter hooks.